**Q: I know not to mark our current org as PHI-free in the Verification Portal, since we hold both a BAA and Legacy ZDR. Could I tell our account team it's PHI-free instead?**

No, the warning applies to both channels. A company that has a Business Associate Agreement (BAA) with Anthropic and also Legacy Zero Data Retention (ZDR) must not confirm that its current organization is free of protected health information (PHI), either in the Verification Portal (Anthropic's site for applying to programs) or through its account team.

With that combination of agreements, the way to get Enterprise Frontier Safeguards (EFS, in beta) is to use it in a new organization. Leave the current organization unconfirmed and plan for EFS to live in the new one.